**`SessionStore` as a mirror of `/data`**

`SessionStore` is the Claude Agent SDK feature behind the second durable-session option in the SDK's Kubernetes hosting cookbook. It mirrors `/data`, the directory holding transcripts, to external storage. The write to local disk still happens first, the store is a mirror, and `mirror_error` is non-fatal. The cookbook's hosting notebook describes this approach under "Making it production-ready". Using it requires a small hook in `server.py` that the cookbook doesn't include yet.